An agent in self-hosted Claude Managed Agents can be paused, restarted, and then paused a second time by the next risk detection check, which reviews recent sessions for risks. The restart in the middle of that sequence is an administrator's action. It is done on the paused agent's page in the console by clicking **Resume**.